**Finding out which desktop tool is waiting for approval (TypeScript)**

An approval function has to know the tool's name and what Claude passed to it. In the beta computer toolset of the Claude TypeScript SDK, those are `ctx.member` and `ctx.input` on a `BetaComputerConfirmContext`:

```typescript
import type { BetaComputerConfirmContext } from "@anthropic-ai/sdk/helpers/beta/toolsets";

const ASK_FIRST = new Set(["type", "key", "hold_key"]);

async function confirm(ctx: BetaComputerConfirmContext): Promise<boolean> {
  if (!ASK_FIRST.has(ctx.member)) {
    return true;
  }
  return askUser(`Allow the "${ctx.member}" tool with this input?\n${shown(ctx.input)}`);
}

const desktop = new MyDesktop(display, { confirm });
```

`askUser`, `shown` and the driver class `MyDesktop` are your own code. Anything outside `ASK_FIRST` is approved automatically, future tools too. Python uses `context.member` and `context.input.to_dict()`.